Elena has written a request hook, which Claude Code's self-hosted Agent Proxy runs on requests, and set its timeout to 60 seconds with `SELF_HOSTED_AGENT_PROXY_HOOK_TIMEOUT_SEC`. The proxy runs under systemd from the example unit, and she needs the service to pick the hook up.

She runs `sudo systemctl edit agent-proxy` and adds lines under `[Service]`:

```
[Service]
Environment=SELF_HOSTED_AGENT_PROXY_HOOKS_DIR=/etc/agent-proxy/hooks
TimeoutStopSec=75
```

The first line names the hooks folder. The second follows a rule: take the hook's timeout plus 15 seconds, and raise `TimeoutStopSec` to that total whenever it exceeds 30 seconds. For Elena, 60 plus 15 gives 75. The default hook timeout of 30 seconds gives 45, which also needs the change. She keeps the example unit's restart, stop, and out-of-memory lines, then restarts the proxy.